A bootcamp's course platform invites each cohort to its Claude Console organization six weeks ahead of the first class. By opening day, students who put off accepting find that their invitations are no longer valid. The developer searches for a setting to stretch the window.

There is none. Organization invites, which the Admin API manages programmatically, expire after 21 days, and the expiration period isn't configurable.

The fix lies in scheduling. The platform should send invites within 21 days of when students are expected to accept, for example two weeks before the first class, and issue new ones to anyone whose invite has lapsed. Pending invites that are no longer needed should be deleted. In a Claude Console organization, inviting a member is a sensitive action, and by default it accepts only an access token with the `org:admin` scope, sent in the `authorization: Bearer` header.